When a cinema chain set up a second copy of its Claude connection, the operator called it `tunnel-west`. Now that copy is being retired, and every example command she finds mentions something else.

The removal commands for a Claude Enterprise MCP tunnel install carry defaults that hold unless a step says otherwise. Helm commands assume `values.yaml` and the name `mcp-tunnel`. Docker Compose commands assume that you run them in the install's deployment directory.

An install with another install name replaces `mcp-tunnel` with its own name in each step and command, and that includes commands on other documentation pages that the procedure links to. For the cinema chain, the scale-down command becomes:

```bash
kubectl -n tunnel-west scale deployment/tunnel-west --replicas=0
```

She makes the same substitution in the log, uninstall and Secret commands for that install.